For each board meeting, a housing nonprofit's operations lead runs a Python script that turns the organization's Claude activity figures into a slide. This quarter the script stopped with a missing-key error on the line that reads `summaries`. The only recent edit was an update of the `anthropic-version` header to `2026-10-21`.

The script calls the activity summaries endpoint of the Claude Enterprise Analytics API. In API version `2026-10-21`, that response stopped including `summaries`, and `data` is the replacement. With `body` as the parsed JSON response, the repair is one line:

```python
activity = body["data"]   # was body["summaries"]
```

Substituting an empty default for the missing key would have silenced the error and produced a blank slide, since `summaries` is absent under this version even when there is activity to report.